The delegation diligence loop, in which you test AI against an analysis you have already completed, ends in one of two ways according to Claude Academy's Claude 101 course. In the first, you validate that the AI produces correct results, which leaves you with an approach you can confidently apply to new data. In the second, several rounds of refinement fail to get the AI there, and you conclude that this task is one you shouldn't delegate to AI.